A structural biologist spends much of her week moving between places rather than doing science. She pulls records from one database, reformats them for an analysis tool, then logs in to a separate machine to run the heavy computation. By the time results come back, she has to reconstruct what she was asking in the first place.

Claude Science is Anthropic's product aimed at this situation. Anthropic describes it as the AI workbench for every stage of scientific research. The company's stated reasoning is that a scientist's work is scattered across dozens of disconnected tools, databases and compute environments, and that every transition between them is where time and context are lost. Anthropic calls that loss toil and says Claude Science is built to solve it, with a scope covering all stages of research.